**Finding which internal policies a new rule touches**

When a regulator issues a new rule, counsel has to work out which internal policies it affects and what in them needs updating. The regulatory-legal plugin from Anthropic's claude-for-legal repository handles this by comparing the regulatory change with the user's indexed collection of policies, called the policy library. The skill that performs the comparison is invoked as:

```
/regulatory-legal:policy-diff
```